An in-house lawyer at a logistics firm opens a folder holding a master services agreement and four amendments signed over six years. Her general counsel wants to know where the deal stands today, and the folder gives her no single document to read.

The amendment-history skill in the commercial-legal (Commercial Counsel) plugin, part of Anthropic's claude-for-legal GitHub repository, is written for this. It has Claude load the base agreement together with all of its amendments and read them in chronological order. From there it produces one of two results. It can summarize what changed across the whole contract over time, or it can follow one provision through every version to its current controlling language, meaning the wording that governs now. The plugin's README says every output is a draft for attorney review, so she still verifies the result and decides.